The Anthropic webinar "Claude Code for State and Local Governments" lists three things that viewers will learn. The first is where Claude Code, Anthropic's agentic coding tool, fits in state and local engineering: legacy comprehension and documentation, test generation, safe targeted changes, and new-service delivery. The second is how terminal-based, repo-local deployment (the tool runs in the developer's terminal and works directly on the repository) can help agencies scale beyond pilots. The third is how to get started.